**An event came through with `"evaluation": {"type": "always_ask"}` and nothing else inside. Is it truncated? And is `always_allow` the same shape?**

That object is complete. On a Claude Managed Agents tool-use event, `evaluation` names the permission policy that produced the outcome, and for these two policies it is just a `type`. Each one pairs with a top-level `evaluated_permission` value:

| `evaluation` | `evaluated_permission` | Meaning |
|---|---|---|
| `{"type": "always_allow"}` | `"allow"` | The resolved policy is `always_allow`, and the call ran. |
| `{"type": "always_ask"}` | `"ask"` | The resolved policy is `always_ask`, and the call paused for your approval. |

Your event is therefore waiting for a `user.tool_confirmation` from you. One caveat applies to the first row: on an `agent.custom_tool_use` event, `"allow"` means that the call is yours to run, not that it ran.